The Pipe17 connector in the Claude marketplace lists tools that take action in Pipe17, an order management system, in addition to tools that look up data. The listed action tools include these three:

```
cancel-order
create-sales-order
fulfill-order
```

The listing also says that Claude can create sales orders, update or cancel orders, and record fulfillments.